**Claude Desktop 1.46388.1 and the re-check interval**

Claude Desktop 1.46388.1 marks the dividing line for how often the app asks Claude for Government about configuration changes made in the portal. That version and later ones re-check about every 10 minutes. Anything earlier re-checks about every 30 minutes. Both figures are approximate, and they describe the periodic check only, since the app also checks at each launch.